Getting Claude to write new content that follows a company's own brand guidelines is the job of one command in Tribe AI's Brand Voice plugin for Claude Cowork. The user describes the piece they want, and that description is passed as the command's argument, whose hint reads `<content request>`. Claude then applies the user's guidelines while creating the content. The command that does this is `/brand-voice:enforce-voice`.